**The `config` object of a cloud environment (Claude API Archive Environment example, beta)**

`config` is the part of a `BetaEnvironment` that holds an environment's settings. In the example response of the beta Archive Environment endpoint, it has `"type": "cloud"` and two nested objects, `networking` and `packages`. The `packages` object keeps one list each for `apt`, `cargo`, `gem`, `go`, `npm` and `pip`.

```json
"config": {
  "networking": {
    "allow_mcp_servers": false,
    "allow_package_managers": true,
    "allowed_hosts": ["api.example.com"],
    "type": "limited"
  },
  "packages": {
    "apt": [], "cargo": [], "gem": [], "go": [], "npm": [],
    "pip": ["pandas", "numpy"],
    "type": "packages"
  },
  "type": "cloud"
}
```